Steering adaptive thinking, the Claude Platform feature in which Claude determines whether and how long to think, follows an order. Step one is effort, the main control, whose levels change both how often Claude thinks and how deeply. Step two is prompt guidance, such as a system prompt line asking for more or less thinking. The second step is for cases where Claude still thinks too little or too much at the effort level already chosen.